**Anthropic's plugins seem to keep themselves current in Claude Code, but the ones from our company marketplace never change. Why the difference?**

The defaults differ. Each entry in Claude Code's `extraKnownMarketplaces` setting, which registers plugin marketplaces, can carry an `autoUpdate` Boolean. When it's omitted, `claude-plugins-official` and most other official Anthropic marketplaces default to `true`, while third-party marketplaces such as yours default to `false`.

To include your marketplace and its installed plugins in background auto-update, set `"autoUpdate": true` alongside `source`:

```json
{
  "extraKnownMarketplaces": {
    "security-plugins": {
      "source": {
        "source": "git",
        "url": "https://git.example.com/security/plugins.git"
      },
      "autoUpdate": true
    }
  }
}
```

The `true` default covers most official Anthropic marketplaces, not all of them.